**Questions to settle before registering an S3 bucket for EFS customer-owned storage**

Customer-owned storage, part of the Enterprise Frontier Safeguards (EFS) beta, keeps a workspace's Sealed Safety Data in a bucket that you own. Registering that bucket through the Admin API produces an External Storage, Anthropic's record of it.

*Must the bucket exist first?* No. Registration may come before creation, and the details you submit are what the Claude Console uses to fill in your setup file.

*Which name should I choose?* Pick a globally unique `bucket_name` of 3 to 63 characters, built from lowercase letters, digits and hyphens. Dots are excluded, and the first and last characters must each be a letter or digit; `acme-claude-retention` qualifies. When the setup file will create the bucket, avoid the name of any bucket you already own.

*Which region?* Give, in `region`, the AWS region of the bucket, chosen from those Anthropic supports. Should the bucket end up elsewhere, activation fails.

*What should I keep from the response?* Store the `id`, which begins with `estrg_`, for later steps. The returned object has `type` `external_storage` and also includes `display_name`, `provider_config`, `created_at` and `updated_at`. A sample new registration shows `status.type` as `pending_configuration` and `setup_template_version` as `null`.

*Can I register again if I lose the ID?* A second registration of the same bucket is refused. Call `GET /v1/organizations/external_storage`, which lists your External Storage, and find the existing record there.